Preventing AI supply chain attacks, raising engineering velocity while cutting toil, and keeping up continuous compliance are the three uses that one software supply chain security vendor attributes to its customers on Claude Marketplace. The same listing says the product delivers "hardened, trusted, and production-ready artifacts" to both engineers and AI agents. These claims come from the listing for Chainguard.